**Q: We keep losing track of when proposed rules stop accepting public comments, and nobody remembers whether we decided to file. Can the regulatory-legal plugin help with that?**

Use `/regulatory-legal:comments`, part of the regulatory-legal plugin in Anthropic's claude-for-legal repository. It tracks comment periods for NPRMs, the proposed rules that are open for comment. The tracker covers three things: which comment periods are open, what their deadlines are, and a decision log on whether to file. The plugin's config also records whether comment tracking is Enabled or Disabled and names a default owner for comment decisions.